**Where the signals live when Claude runs in Microsoft Foundry**

An operator wants to know how heavily a service uses Claude, whether it is being throttled and what it costs. With Claude in Microsoft Foundry, the answers come largely from Azure.

Consider throttling first. Exceeding a rate limit yields `429 Too Many Requests`, but responses do not carry Anthropic's standard rate limit headers. That covers `anthropic-ratelimit-tokens-limit`, `anthropic-ratelimit-tokens-remaining` and `anthropic-ratelimit-tokens-reset`, plus the matching `anthropic-ratelimit-input-tokens-*` and `anthropic-ratelimit-output-tokens-*` headers. Azure's monitoring tools take over the job of managing rate limiting.

Those tools divide the work by type of question. "Did errors or latency rise this morning?" belongs to Azure Monitor, which tracks API usage, latency and error rates. "What did the failing requests and responses look like?" belongs to Azure Log Analytics, where request/response logs are queried and analyzed. "What will Claude cost us at this pace?" belongs to Azure Cost Management, which monitors and forecasts costs tied to Claude usage.

The cost itself arrives through the Azure Marketplace. Usage is expressed in Claude Consumption Units (CCUs), is metered every hour and shows up on the customer's Azure bill.

Investigation depends on history being kept. Anthropic recommends a rolling activity log of at least 30 days, both to understand usage patterns and to look into potential issues. The customer configures Azure's logging services inside its own Azure subscription. Switching logging on does not give Microsoft or Anthropic access to content beyond what is necessary for billing and service operation.